Claude Fable 5, 5.1, and 5.2 and Claude Mythos 5, 5.1, and 5.2 count a prompt at roughly 30 percent more tokens than models released before Claude Opus 4.7. The figure is approximate, since the exact increase depends on the content. These models use the tokenizer introduced with Claude Opus 4.7, and both their reported usage and their billing follow that tokenizer's counts.